**Field guide: the Create key dialog in the Claude Console**

Creating an Anthropic API key in the Claude Console involves a dialog that can contain four fields: Name, Expires, Linked account and Scope. Which of them appear depends on your organization and your role in it, so your dialog may have fewer than four. The values below are the ones that the Claude Academy course "Building with the Claude API" recommends to its learners.

| Field | Course setting | Note |
|---|---|---|
| Name | Anthropic Course | The name lets you identify the key later. |
| Expires | A period such as 30 days | The period should be long enough to finish the course. |
| Linked account | Your own account | Leave it as it is. |
| Scope | Default workspace | The course's requests lack the header that an organization-wide key needs. |

Scope has a direct effect on how requests must be made. A key that covers the whole organization needs an extra header on its requests. The course doesn't send that header, which is why learners pick Default workspace instead.

For Expires, 30 days is an example rather than a fixed requirement. The test is whether the period covers the time you need to complete the course, so a learner who expects to take longer picks a longer period.